# Checklist: before a scheduled job posts a follow-up message

A nightly job sends a `user.message` to long-lived Claude Managed Agents (beta) sessions that use async tools. The previous turn may have stopped while the agent's scripts were still open, so check these points for the primary thread.

- [ ] **Inference geography.** While the workspace doesn't allow the session's inference geography, the API rejects the message.
- [ ] **Budget reached.** A new message gets a 400 error. One that the API accepted just before the cap waits at least until you raise or remove the budget. The server ends some scripts itself at the cap. If a call waits on you, the thread idles with `requires_action`; once you answer, the script continues or the server ends it, and `budget_reached` comes when no script is open.
- [ ] **Refusal.** The message leaves scripts open, and the agent can read it before they end. New calls fail with no event until the agent gives a response that isn't a refusal. Only idle events report refusals, so a working script delays the report, and if the agent reads your message first, no event reports it at all.
- [ ] **`billing_error`, the tool use limit, or the compaction limit.** Scripts stay open after the message.
- [ ] **Another `exhausted` error from a model request.** This is a `session.error` whose `retry_status` has the type `exhausted`. Scripts stay open here as well.
- [ ] **Another `exhausted` error from outside a model request.** The message ends scripts if it comes before the thread goes idle. A script that waits only on you survives, and the rule doesn't cover an error that comes as a thread starts to run again.